**Routings and operation actuals as join inputs**

Routings and operation actuals are the two inputs from which the `quote-build` skill in Claude for Manufacturing derives machine hours. The plugin's data-consolidate skill builds its dataset around six join keys, and neither input adds a seventh. A routing joins on part. An operation actuals row joins on production work order and part. Work center appears in both and is carried as a pair in the way a key is, but it is mapped rather than joined.